Two changes are blocked in a Claude parent organization for as long as one of its domains signs in through two or more identity providers, a setup called split domains (beta on Enterprise plans and Claude Platform, with centralized management enrollment). One is an organization switching to a particular provisioning mode, and the other is an organization joining the parent with that mode turned on. The mode in both cases is just-in-time (JIT) provisioning.